**Q: I pasted a huge log into Claude Code, got "Prompt is too long", then sent a short "try again". It still won't recover. Shouldn't auto-compact rescue this?**

Not in this case. Claude Code does have a last-resort form of automatic compaction for when it can't summarize a whole exchange: it keeps your newest prompt verbatim and summarizes what precedes it. However, it skips that recovery when the content it would carry forward contains no model reply and less than about 1,000 tokens of your own text. A short retry sent after an oversized paste fits that description.

Run `/clear` to start fresh, and then resend your request with less pasted text.